Edits to earlier turns return errors by default on Claude Sonnet 5.6, and rewriting past messages isn't the only thing that qualifies. Suppose a conversation is in progress and you strip a nonstandard keyword such as `nullable` from one of its tool definitions. The messages are untouched, yet the request still carries an edit: on Claude Sonnet 5.6, modifying a tool's schema in a running conversation counts as one.